An engineering lead at a logistics company wants to hand some of his team's repository work to an assistant that acts without being prompted each time. Before he agrees to anything, he wants to know what he will have to decide when designing such a setup, so he can raise the right questions with his team.

For Claude Code, the feature is called a routine, which the abstract of Anthropic's Code with Claude session on proactive agent workflows describes as making Claude Code a proactive teammate that reads a repo and opens a pull request. According to that abstract, three kinds of decisions lie behind any routine: trigger, context, and steering. The session promises to teach attendees these three decisions, so the lead can organize his planning discussion around trigger, context, and steering as separate questions.